Web review pages truncate, paginate and reorder their content, so anything fetched from them is an incomplete picture. For that reason, when Claude has to rely on a business's public pages because no export is available, the review-reputation skill in Anthropic's Small Business plugin requires it to flag the pull as partial in the run's closing Sources block. A third route exists as well: the owner can drop review text straight into the chat, and the skill labels it with the tag `[Review]`.